The `in-house` role in the litigation-legal plugin's `cold-start-interview` skill (GitHub repository anthropics/claude-for-legal) produces the full in-house practice profile. That profile contains a Company profile, Risk calibration with rows for ASC 450 (an accounting standard), reserves and board memos, an Outside counsel bench, and a Board/audit committee memo part. Sections that only fit a solo practitioner, namely fee structure, retainer and contingency, are either omitted or marked N/A.